**Q: Claude Admin API: role names for workspace members? Same strings as the org roles?**

They are separate strings, and each starts with the `workspace_` prefix. Claude Platform has four workspace roles:

- `workspace_user`
- `workspace_developer`
- `workspace_admin`
- `workspace_billing`

Don't confuse them with the organization roles of a Claude Console organization, which are `user`, `claude_code_user`, `developer`, `billing` and `admin`. When your code deals with a person's role in a workspace, use one of the four prefixed names, for example `workspace_developer` rather than `developer`. Note that the workspace list has no prefixed counterpart to `claude_code_user`.